Hoping to build a dashboard of every conversation its members have with a Claude-based workout coach, a gym chain points its analytics job at the storage bucket it holds for the coach's safety data. The job finds only a handful of readable conversations out of thousands, and the chain files a bug with the developer.

The behavior is by design. Under Enterprise Frontier Safeguards (EFS) on Claude Platform, a customer's own bucket receives Transcripts, the readable copies of prompts and responses, only for requests that lead to a Safety Case, which the customer's team then reviews. Ordinary coaching chats that lead to no Safety Case produce no Transcript. The developer should tell the chain that its bucket's Transcripts are not a complete conversation log and can't feed a dashboard of all member activity.